**My colleague created some Claude batches yesterday and my requests can't see them. What decides which batches are visible?**

The Workspace does. Batches created through Claude's Message Batches API, which handles Messages requests asynchronously in bulk, are scoped to a Workspace in the Claude Console. A request can view all batches that were created within the Workspace it runs in, along with their results.

The first thing to check is whether your requests run in the same Workspace where your colleague created those batches. When they do, the batches and their results are viewable to you as well. Workspaces appear in the Console at https://platform.claude.com/settings/workspaces.